**Reviewing last week's misroutes, I see the same few patterns repeating. Our support-ticket classifier calls the Claude API with `claude-haiku-5-5`. What's the usual fix for errors you can see coming?**

Address them in the prompt. For each predictable edge case, consider adding an explicit instruction or an example that shows how that kind of ticket should be handled.

Three patterns come up commonly in ticket routing. Implicit requests are needs that the customer states indirectly. Emotion can overshadow intent, so a dissatisfied tone draws attention away from the underlying problem. Several issues can also arrive in one ticket, which leaves the primary concern unclear.

That list isn't exhaustive. Your queue might have edge cases of its own, and those deserve the same treatment: a written rule or a worked example in the classification prompt.